An endpoint subscribed to `memory_store.created` and another subscribed to `session.budget_reached` stand in the same position on HIPAA: neither use is eligible. Both rely on webhooks, a sub-feature of Claude Managed Agents (beta), and the HIPAA status is set for the product as a whole and passed to every sub-feature. For Managed Agents that status reads "Not eligible".